**`anthropic._compat.get_model_fields`**

`get_model_fields` is a function in the `anthropic._compat` module of the Anthropic Python SDK. The CLAUDE.md of the anthropic-sdk-python repository tells contributors to use it when reading a model's fields, because the SDK's code must work under Pydantic v1 as well as v2. Other differences between the two Pydantic versions are routed through `_compat.py` or `_models.py`.

```python
from anthropic._compat import get_model_fields
```